**Q: We'd like to copy OpusClip's approach. How does their team go from an idea to a reusable Claude Code workflow?**

Anthropic's case study says every OpusClip workflow follows the same methodology. Each new use case starts with unstructured data, such as screenshots, CSVs, and text files dragged into Claude Code. Once the output is validated, the process is turned into a Claude Code skill and uploaded to a shared GitHub repo. Skills are folders with instructions, scripts, and resources. Because an OpusClip skill includes the instructions, it teaches the process as it runs it, so no separate training doc is needed.